**Q: I'm curious about the mechanics. If Claude never sees a key saved as a network secret in Claude Code, how does the key end up on the outgoing request at all?**

Anthropic's agent proxy attaches it. A session in a Claude Code cloud environment runs in a virtual machine (VM), and a network secret is an API key or token stored on that environment. When Claude makes a request, the request first leaves the session's VM. The agent proxy then adds the stored key, provided the request is going to a host that you listed. Because the key is added only after the request has left, it stays outside the VM. The host list is the condition: only requests to listed hosts get the key.